When an MCP server receives input responses addressed to a task that it does not recognize, the recommended reply is a JSON-RPC error instead of the empty acknowledgement used for success. The requirement level is SHOULD, not MUST. It applies to a `tasks/update` request whose `taskId` matches no known asynchronous task. The rule comes from the Model Context Protocol Tasks Extension proposal, SEP-2663, dated 2026-04-27, which captures the design as accepted and omits any protocol changes made after finalization.